Having worked out which Idira identity may call Claude, the developer of a knitting-pattern converter is stuck on the rest of the request: where to say which account, workspace and permissions that identity receives.

Those settings belong to the federation rule in Workload Identity Federation. The example rule for an Idira Secure Workload Access (SWA) workload surrounds `match` with six other fields:

```json
{
  "name": "swa-prod-my-service-account",
  "issuer_id": "fdis_...",
  "match": {
    "subject_prefix": "spiffe://prod.example.com/k8s-nodegroup/ns/my-namespace/sa/my-service-account",
    "audience": "https://api.anthropic.com"
  },
  "target": {
    "type": "service_account",
    "service_account_id": "svac_..."
  },
  "workspace_id": "wrkspc_...",
  "oauth_scope": "workspace:developer",
  "token_lifetime_seconds": 600
}
```

`issuer_id` refers to the federation issuer (`fdis_...`), `target` names the service account that the converter acts as (`svac_...`), and `workspace_id` identifies the workspace (`wrkspc_...`). The example sets the scope to `workspace:developer` and the token lifetime to 600 seconds. These values work in the Claude Console wizard or through the Admin API.